A maintainer shipping a library on top of `anthropic` Python SDK 1.x makes the move to `httpx2`, the SDK's `httpx` fork, by editing imports. A module using `httpx` only for the SDK can write `import httpx2 as httpx`, while one that also calls other services imports both and switches just the SDK-bound objects. Changing how `httpx` and `httpcore` resolve across the user's entire process is an option for applications alone, so the library's import path must not contain `httpx2.alias_httpx()`.

```python
import httpx   # other services
import httpx2  # objects handed to the SDK
from anthropic import Anthropic

client = Anthropic(timeout=httpx2.Timeout(60.0, connect=5.0))
```